Pressmaster was an early adopter of Claude and began using the models in 2023, before API access was available, according to Anthropic's case study. CEO and co-founder Raoul Plickat said, "Even in those very early stages, we noticed that Claude had something unique when it came to content quality and depth." He added that it gave the team a level of confidence in AI-generated content that they had not experienced with other models at the time.